A `status` field, a pinned seed, normalisation before comparison and randomised A/B are four small changes that can resolve a finding from an eval audit, the soundness check on an eval for Claude models, prompts or configurations. Re-drawing the train/test split is another change of this size. When a finding needs only an edit like these, the auditor offers the fix and makes the change instead of just flagging the problem.